"Take a look at the lesson plan, student materials, and observation template — anything you'd like me to adjust?" is an example of a question that Claude is required to put to a teacher after delivering lesson documents. It must cover each of the artifacts made and leave room for change requests, and omitting it is not allowed. The requirement appears in Step 5c of the `k12-lesson-plan-creation` skill, part of Anthropic's k12-teacher-skills repository.